`response.content` in a Claude Messages API response holds content blocks, each with a `type`. To pull out the first text answer in Python, filter for blocks whose `type` is `"text"` and take the first match with `next`. The second argument to `next`, an empty string, is returned when the response has no text block. Here `response` is the result of `client.messages.create(...)`.

```python
text = next((b.text for b in response.content if b.type == "text"), "")
```